A founder clones Anthropic's GitHub repository anthropics/launch-your-agent and finds a long reference file listing the building blocks of a hosted agent service. One line in it seems to disagree with a documentation page she has open in her browser, and she needs to know which to trust.

The file is `cma-primitives.md`, an inventory of Claude Managed Agents (CMA) features and primitives, and it settles the matter itself: "**live public docs win** over this file" whenever the two drift apart. It was compiled from a full read of the docs under `https://platform.claude.com/docs/en/managed-agents/` on 2026-06-14, then refreshed against the live docs and the public release notes on 2026-09-21. Its job is to be the design basis for the repository's "launch your agent in ~60 min" skill. The founder should follow the live page.